Finaloop's listing on the Claude marketplace makes an accuracy claim about the plugin's answers: "Every answer is reconciled to the penny." It goes on to describe the results as "numbers you can defend in a board meeting." This is the listing's own statement about Finaloop, a plugin for working with business accounting data from a Claude conversation.